**`kubectl logs` run twice into `~/tunnel-logs.txt`**

`kubectl logs` collects the logs of a compromised Claude Enterprise MCP tunnel on a Helm install. A shell loop runs it with `--previous=false` and then `--previous=true`, appending both results to `~/tunnel-logs.txt`:

```bash
for p in false true; do
  (umask 077; kubectl logs -n mcp-tunnel -l app.kubernetes.io/instance=mcp-tunnel --previous=$p \
    --all-containers --prefix --timestamps --tail=-1 --ignore-errors --request-timeout=20s >> ~/tunnel-logs.txt)
done
```

Spend no more than 1 minute on saving logs. Each further install needs a different file name. The command assumes the install name `mcp-tunnel`.